**Before I ship: which mid-conversation changes can bite me when Claude's thinking is in use?**

Watch two kinds on the Messages API.

The first is the thinking type, the `type` value in the `thinking` object, such as `"adaptive"`. Changing it between requests makes cached messages miss, so you lose prompt cache hits on the message history.

The second is edited history. Changing the system prompt, the tools, or earlier messages can make later thinking blocks invalid. Thinking blocks are the response parts that carry Claude's reasoning forward between turns. Some edits are safe, and the preserved thinking rules define which.

In practice, keep one thinking type through a cached conversation, and check any planned edit against those rules first.